Reusing one uploaded dataset across several Claude Managed Agents (beta) sessions produces a copy for each session that mounts it, yet none of those copies count toward Files API storage limits. Each copy is the session's own instance of the file, and the platform gives it a fresh identifier: a new `file_id`, separate from the ID that the upload returned.